**How to trace the access levels on an outside artifact invitation**

These steps use the Compliance API activity feed to show what an email invitation to a Claude artifact granted over time to someone outside the organization.

1. Request the relevant types with the `activity_types[]` filter, and keep paging until `has_more` is `false`, since a page can hold fewer than `limit` activities while more remain.

```
GET /v1/compliance/activities?activity_types[]=claude_artifact_invite_created&activity_types[]=claude_artifact_invite_role_updated&activity_types[]=claude_artifact_invite_revoked
```

2. Start from `claude_artifact_invite_created`. It is recorded in the artifact owner's organization whenever a member invites or re-invites an outside address, so a created activity is not always a first invitation. The actor is the member who sent it. Note `claude_artifact_id`, `claude_artifact_invite_id`, `role` and `invitee_email`, the address it was sent to.

3. Collect the other activities that share the same `claude_artifact_invite_id`.

4. Read each `claude_artifact_invite_role_updated` as a before-and-after pair. An activity with `previous_role` of `commenter` and `role` of `reader` means the invitation granted commenter access earlier and reader access after the change.

5. Check `invitee_user_id` on each update. When present, it is the tagged user ID of the outside account that had accepted. When absent, the invitation was still pending.

6. Look for `claude_artifact_invite_revoked`, also recorded in the owner's organization, with the withdrawing member as actor. Any access the invitation had granted ends there, and `role` shows the level it granted. No `invitee_user_id` on this activity means that nobody had accepted before the withdrawal.